The `config/` directory holds the files that you edit at the start of a no-gap change to a Claude Enterprise MCP tunnel on Docker Compose, the procedure that starts a second Compose project before stopping the first. Editing those files is step 1, and you skip it if the edits are already in place. New images follow a different path: begin with the "Upgrade to a new release" procedure, which sets the images and then sends you on to the no-gap steps. Like the rest of the procedure, step 1 runs in the install's deployment directory.